`CLAUDE_AX_SCREEN_READER` is Claude Code's screen reader mode variable. Neither it nor any other `CLAUDE_AX_` variable, such as `CLAUDE_AX_STARTUP_QUIET_MS`, can be set from `env` in project or local settings. Three more variables share the restriction: `CLAUDE_CODE_USER_DIALOG_TIMEOUT_MS` sets the timer on an unanswered dialog, `CLAUDE_CODE_DISABLE_ATTACHMENTS` turns off attachment processing, and `CLAUDE_CODE_DISABLE_FILE_MENTIONS` stops the expansion of `@` mentions of files and directories. Before v2.1.290, those files could still set the dialog timer variables and `CLAUDE_CODE_DISABLE_ATTACHMENTS`.